**Why does a plugin's page show two different usage numbers?**

*I'm new to administering our Claude Enterprise org. I opened one of our plugins from the Inventory tab and saw Users (30d) next to Activity (30d). Shouldn't they match?*

They measure different things, so they can differ. In a Claude Team or Enterprise organization, a plugin's or skill's page opened from the **Inventory** tab in **Organization settings** shows both figures. **Users (30d)** counts the distinct people in your organization who used the item in the last 30 days. **Activity (30d)** counts the number of times the item was used over those same 30 days. Look at the first figure to learn how many people use the item, and at the second to learn how often it gets used.